An organization that wants its Messages API usage grouped into time buckets can request that report through the Claude API. The call is `GET /v1/organizations/usage_report/messages`, and the beta reference lists it under the name Get Messages Usage Report. Its description there opens with the tag [Legacy], so it is one of the legacy reporting endpoints.